**Enterprise Grid admin here. Will removing the org-wide installation erase our Claude Tag transcripts?**

**Answer:** No, removing the organization-wide installation from an Enterprise Grid leaves them in place. Claude Tag session transcripts, which the Compliance API remote session endpoints return to Claude Enterprise organizations, have no default retention period. Four events do delete them:

- Removing the channel from Claude Tag, apart from what a channel removal leaves
- Deleting the channel in Slack
- Disconnecting the Slack workspace or the Enterprise Grid
- Uninstalling the Slack app from a workspace

Note that disconnecting the Grid is on that list, unlike removing the organization-wide installation. Deleted transcripts aren't recoverable through the Compliance API, so export what you must keep before you remove a channel or disconnect a workspace.